Six hours down to one: that is the change Anthropic reports in the preparation time for executive briefing documents on its sales team when Claude assists. The account executives behind that figure keep a knowledge base for customers organized by project, collecting meeting notes, prep documents and research. They do this account management every day in Claude for Work.